Merging works for two results of an async tool call in the Claude Messages API when no response from Claude separates them and the older one is a progress update. For example, an update saying "Step 2 passed." and a newer `"completed"` result saying "Deploy finished." become one block with both outputs and the newer `status`:

```json
{
  "type": "tool_result",
  "tool_use_id": "toolu_example",
  "status": "completed",
  "content": "Step 2 passed. Deploy finished."
}
```

An older result that is final calls for deleting the newer one instead. Either edit resolves the 400 error `each tool_use must have a single result`.